A different connection, in Claude Desktop, means that a device's own inference connection doesn't match the one named by the bootstrap server, the HTTPS endpoint that supplies per-user configuration. Connections differ when, for example, they name a different provider, address, region, project, or workspace. A rotated or per-user key can also count, and so can an invalid value in the server's connection. After you correct an invalid value, have users restart Claude Desktop. On version 20.24353.0 or later, a difference makes the app wait at launch for a valid connection from the server.